**Seeing every agent job a team has set up**

Priya has just inherited a logistics company's automation project. Her predecessor configured several agent jobs on Claude Platform and left behind a spreadsheet that nobody trusts. She wants the real inventory, straight from the system.

The Claude API's Managed Agents beta has an endpoint for this, called List Deployments: `GET /v1/deployments`. It returns the Managed Agents deployments as a paginated list, so a large inventory arrives one page at a time. Because the feature is in beta, Anthropic's example requests carry the header `anthropic-beta: managed-agents-2026-04-01`, and Priya sends it too:

```bash
curl https://api.anthropic.com/v1/deployments \
    -H 'anthropic-version: 2026-10-21' \
    -H 'anthropic-beta: managed-agents-2026-04-01' \
    -H "Authorization: Bearer $ANTHROPIC_API_KEY"
```

The deployments come back in the response's `data` array, which she uses to rebuild the spreadsheet.